**Q: There's a big number sitting in Undeposited Funds in my Zoho Books at month end. That's money in the bank, so the close should count it as cash on hand, shouldn't it?**

No. The Zoho Books reference for the month-end-prep skill, in Anthropic's Small Business plugin, notes that `Undeposited Funds` shows up in the results of `list_bank_accounts` as a cash account, not as a bank. A large balance there at month end represents customer payments that have been received but not yet deposited. The skill directs Claude to name that balance as an open item in the close and not to report it as cash on hand.